Hana is a freelance web developer who pays for an individual Pro plan. A client's engineering manager, whose company uses a pay-as-you-go API Console account, asks whether both of them can have Claude scan code for vulnerabilities, or whether one of them needs to upgrade first.

Neither has to change plans. The automated security review features in Claude Code, meaning the `/security-review` command and the GitHub action that reviews pull requests, are available to all Claude Code users. That group includes people on the individual paid plans, which are Pro, Max and Ultra. It also includes individual users and enterprises with pay-as-you-go API Console accounts. Hana qualifies through her Pro plan and the manager's company through its Console account, so each can open a Claude Code session in a project and run `/security-review`.